The Claude Academy connector links Claude to Claude Academy, Anthropic's free learning site for Claude at academy.claude.com. With the connector enabled, Claude can search Academy's courses, tutorials, and use cases and read them within the conversation. Each answer carries a link back to academy.claude.com so the learner can continue on the site. The connector is read-only, and using it requires no account and no sign-in.